**`--debug` (Claude Code CLI)**

`--debug` enables debug mode in Claude Code and optionally filters by category. A filter can list categories separated by commas or use the `!` form:

```bash
claude --debug='mcp,startup'
claude --debug='!mcp'
```

The filter binds only when it is attached with `=`. If a space separates the filter from the flag, debug mode is still enabled, but no filtering is applied.